## FAQ: who owns what under `/mnt/memory`?

These answers apply to Claude Managed Agents in a `self_hosted` environment, where the Python, TypeScript or Go SDK's `EnvironmentWorker` mounts memory stores. The feature is unavailable on Claude Platform on AWS and on Claude Models on Google Cloud (Anthropic managed).

**Can the worker host run Windows?**
Not for memory stores. They need a POSIX host, meaning Linux or macOS, and a case-sensitive filesystem is recommended.

**What do I create ahead of time?**
Only the parent directory, owned by the user who runs the worker, before the worker starts:

```bash
sudo mkdir -p /mnt/memory && sudo chown "$USER" /mnt/memory
```

**Should provisioning also make a folder for each store?**
No. Those directories belong to the worker: it makes one when a session begins and removes it when the session finishes. If it finds something already at that path, it refuses the work item, so a pre-created `/mnt/memory/user-preferences/` blocks sessions that attach "User Preferences".

**May a cleanup script delete `.anthropic-memory-store`?**
It must not. Each store directory holds this marker file, and the worker will not sync a directory in which the marker is missing or has been changed.

**Can two sessions on one host use the same store at once?**
They cannot, because both would need the same path under `/mnt/memory/`. Put every session in its own sandbox. Launching one container per claimed work item meets this rule with no further work, provided the image has a writable `/mnt/memory`.